plugin-dev is an official Claude Code plugin whose purpose is building other Claude Code plugins. It provides skills for creating skills, hooks, commands and agents. The claude-automation-recommender skill, which analyzes a codebase and suggests Claude Code automations, files plugin-dev under Development & Code Quality and recommends it when the codebase shows that the user is building plugins.